# Review of a draft testing note for a Python MCP server

A teammate submitted this note for a server built with the Python MCP SDK:

```text
Testing
1. Connect the server to Claude and ask it to call each tool.
2. For debugging: mcp dev mcp_server.py
3. Wait for "Connected", open Tools, click "Run Tool".
```

**Comment on line 1.** Connecting to Claude is not needed for basic checks. The MCP Inspector, the browser-based tester that line 2 launches, eliminates the need to wire the server to Claude or another application just to test basic functionality. It makes development faster and more focused, and it becomes essential as a server gains complexity, so the note should lead with it.

**Comment on line 2.** Please add the prerequisite. `mcp dev` now starts version 2 of the inspector, and version 2 needs Node.js 22.19 or later.

**Comment on line 3.** This wording describes version 1, where a connected server shows the status Connected and a navigation bar with the tabs Resources, Prompts, Tools, Ping, Sampling and Roots. "Run Tool" is also the version 1 label. The version 2 button is "Execute Tool", so the note should use that name.

**Missing content.** The note treats the inspector as a debugging fallback and never describes the everyday loop that it supports. A suggested addition follows:

```text
Loop: change the server code, test individual tools in the inspector,
verify results without a full application setup, debug issues in isolation.
```